**I assumed the bulk-dismiss event in the Compliance API would list which join requests got dismissed. Where is that field?**

There isn't one. In the results of `GET /v1/compliance/activities`, an `org_join_requests_bulk_dismissed` activity has no fields of its own. It carries an `actor` and five optional common fields: `type`, `id`, `created_at`, `organization_id` and `organization_uuid`. The same shape applies to `org_join_request_created`, `org_join_request_dismissed` and `org_join_request_instant_approved`. A parser for these four activity types therefore only needs to handle the actor and those common fields, and it should allow for `organization_id` and `organization_uuid` being null.